When a Model Context Protocol proposal is still unfinished as its intended specification release approaches, the proposal is what shifts. It carries over to a later cycle while the scheduled release keeps its date. This handling of incomplete MCP proposals is part of SEP-3398, "Release Cycle Updates," the process proposal with an acceptance date of 2026-10-14.